**I listed install commands at the top of `CLAUDE.md`, expecting Claude Tag to run them at the start of every session like a bootstrap script. Isn't that how it works?**

No, `CLAUDE.md` isn't an unconditional setup step. Claude Tag reads a repository's `CLAUDE.md` as guidance and acts on it when it begins work that calls for it. To get an install run reliably, phrase it as a precondition of the work it supports, so Claude runs it whenever a task touches that code:

```markdown
install the SDK before building or running tests
```

Expect the install to happen again each time Claude works in the repository, since every session gets a fresh sandbox. If all sessions in a channel need a tool, an admin can add its install commands to the setup script of the channel's environment.